**Counting edits from the response undercounts them**

A request to Claude Fable 5.2 might change the system prompt and also drop a block from an earlier user message. Both edits violate preserved thinking, the Claude API check that ties `thinking` blocks to the conversation that produced them, yet just the earliest edit is reported: the diagnosis header carries the first failing block's cause. To recover the rest, take the pair of requests where the conversation first broke and compare them with `prefix_diff.py`. In the diagnosis, this stacked situation is marked by the kind `multiple`.